**How the Bedrock endpoint URL is chosen**

A workflow that runs Claude Code on Amazon Bedrock does not have to spell out the API endpoint. The Claude Code Base Action (`anthropics/claude-code-base-action@beta`) builds it from the `AWS_REGION` environment variable, producing an address such as `https://bedrock-runtime.us-west-2.amazonaws.com`. When a different Bedrock API endpoint URL is wanted, the automatic value can be replaced by setting a second environment variable, `ANTHROPIC_BEDROCK_BASE_URL`.